Some MCP (Model Context Protocol) servers ask the client for something as soon as initialization finishes, most often through URL elicitation, with no client request in progress. The encouraged replacement is to defer the request. Once the client sends a request that actually depends on the information, for example a `tools/call`, the server asks for it inside that request's scope. This lazy approach is the guidance that SEP-2260, created on 2026-02-16, offered for unsolicited post-initialization requests.